**I switched Claude Code to fullscreen and want to read back through a long session without the mouse. Are there vim- or less-type keys?**

Yes. Fullscreen rendering, a research preview in the Claude Code CLI, has a transcript mode for reviewing the conversation, and `Ctrl+o` toggles between it and the normal prompt. Once you're in, the keys follow `less`:

| Key | What it does |
| :- | :- |
| `j` / `k` or `↑` / `↓` | Move one line |
| `g` / `G` or `Home` / `End` | Go to the top or the bottom |
| `{` / `}` | Go to the previous or next prompt |
| `Ctrl+u` / `Ctrl+d` | Move half a page |
| `Ctrl+b` / `Ctrl+f` or `Space` / `b` | Move a full page |

Any of `Ctrl+o`, `Esc`, or `q` takes you out of transcript mode and back to the prompt.